**Checking whether a Managed Agents thread is archived**

One nullable timestamp on a Managed Agents session thread object tells you both whether the thread has been archived and when that happened. A date-time string means the thread was archived at that time, while null means it is not archived. In the Claude API's beta sessions endpoints, including the response of Archive Session Thread, this timestamp is the `archived_at` field, which sits beside `created_at` and `updated_at`.